**Q: Can I drop one link in our Slack channel so the whole team can join our Claude organization? And what if I want to kill it later?**

Admins and above on Claude Team and Enterprise plans can generate a shareable invite link, which spares you from entering email addresses individually. Copy it from Organization settings > Organization and access, then post it in Slack, an email thread or a team wiki. Organizations that use single sign-on (SSO) don't have invite links.

There are two ways to retire a link. Disabling it, which admins can do at any time, makes all existing links invalid immediately. Regenerating it gives you a new link and invalidates the previous one, so update any place where the old one was posted.